Cato AI Security, from Cato Networks, integrates with the Claude Compliance API to secure, govern, and audit all Claude interactions. It enforces real-time policies, prevents data leakage, and maintains comprehensive compliance visibility. The Compliance API is Anthropic's interface through which security platforms monitor Claude activity, and it is available to Claude Enterprise plans and Claude Platform customers. Cato Networks provides a setup guide for the integration.